Two situations in Claude Messages API streaming can call for steps other than ordinary capture-and-resume recovery, in which a saved partial response is sent back for continuation. One arises when the stream hits `max_tokens` or the server timeout. The other arises when a request carrying a resumption token has its stream fail. The dedicated steps for these cases apply only if the request enables Resumable Messages, a feature that is in beta.